Suppose a platform ships Claude Code in its hosted sandboxes and wants to turn off Claude account sign-in, or block users from supplying their own API key. Anthropic does not allow either change without a mutual agreement to the contrary, because no built-in authentication method may be removed, disabled, or restricted. The rule is part of the condition that the Claude Code binary must not be modified: a hosting customer installs and runs it as published by Anthropic.